With a board meeting tomorrow, a nonprofit director asks what checking Claude is meant to do before handing over a finished deck, and whether that checking could go on endlessly.

The pptx skill in Anthropic's anthropics/skills GitHub repository, which instructs Claude on PowerPoint files, makes quality assurance (QA) mandatory in three kinds:

- Content QA looks for missing content, typos and wrong order.
- File QA runs a validation script on the `.pptx` file.
- Visual QA inspects images of every slide.

The skill explains why: the first render, meaning the first conversion of the slides into viewable form, usually has a few real issues such as overlaps, overflow or misalignment. It also sets an end point. Claude is to find and fix those issues, re-render only the slides it changed, and stop. If two of the director's slides needed repairs, only those two are re-rendered.